Industry Overview, pages 25-30 of the initiating-coverage report template in Anthropic's financial-services repository, lists six charts for an equity research initiation report. They are market size evolution as an area chart with CAGR (compound annual growth rate), a 2×2 competitive landscape map, a market share pie chart, market share evolution over time as a line chart, TAM (total addressable market) segmentation, and industry trend charts.